A freight company runs two services that summarize shipping notices with Claude Haiku 4.5 on Amazon Bedrock. One calls the `bedrock-runtime` endpoint and the other calls `bedrock-mantle`. An engineer plans to paste a single new model string into both to reach Claude Haiku 5.5.

Each Amazon Bedrock endpoint has its own model ID, so the two services need different strings.

| Endpoint | Claude Haiku 4.5 | Claude Haiku 5.5 |
| --- | --- | --- |
| `bedrock-runtime` | `global.anthropic.claude-haiku-4-5-20251001-v1:0` | `global.anthropic.claude-haiku-5-5` |
| `bedrock-mantle` | `anthropic.claude-haiku-4-5` | `anthropic.claude-haiku-5-5` |

On `bedrock-runtime`, both models also accept a regional prefix in place of `global.`. If the first service used such a prefix with Claude Haiku 4.5, that form of ID is available for Claude Haiku 5.5 too. AWS's model card for Claude Haiku 5.5 lists the regions where each endpoint serves the model, so the engineer checks it before deploying.